**Q: I have the ID of a dropdown custom field in Jira Cloud. That alone should be enough to fetch its allowed options, right?**

No, you also need a context ID. In the Jira Cloud REST API, the options of a select-list custom field are defined per context, and a context describes which projects and issue types the field applies to. The jira-api skill in Anthropic's claude-tag-plugins repository documents two calls, made in order:

```
GET /rest/api/3/field/{fieldId}/context
GET /rest/api/3/field/{fieldId}/context/{contextId}/option
```

The first call returns the field's contexts and gives you the `contextId`. Put that value into the second call, which returns the options for that context.